Kofi, a data analyst, converts the approval outcome in remote session transcripts to a yes/no column and fills every missing value with "no". His denial rate now looks far too high.

He is flattening `decision`, a field on Control blocks (`type: "control"`) from the Compliance API's remote session messages endpoint (`GET /v1/compliance/apps/sessions/remote/{claude_remote_session_id}/messages`). Its meaning depends on the block's `subtype`:

- On `permission_response`, an answer to a permission request, it is `allow` or `deny`, or null when the server cannot tell what the answer decided.
- On `remote_tool_call`, a request sent to the user's computer, it is `allow` when the request was sent as allowed, `deny` when the session reported that the call was declined, and otherwise null.
- On other events it is null.

Kofi should count only `deny` as a denial and keep null separate. An `allow` does not prove that the call ran.